**We have our own certificates on a Claude Enterprise MCP tunnel, so "Replace your own CA" is the procedure for us, right? Our CA has about two months left.**

Only if what you supplied was a certificate authority (CA) together with its key, meaning `caSecret` in your Helm values or `--ca-dir` on the Docker Compose `setup` service. The restriction exists because those steps place the CA key in the deployment. If you supplied only a server certificate (`serverCertSecret` on Helm), a separate procedure applies.

If you did supply a CA and key, two months is already a problem. The setup component issues every server certificate for 90 days, and it refuses a CA that expires sooner than that. The replacement is meant to finish more than 90 days ahead of the CA's expiry date.